# The architecture of a Claude Agent SDK program

The Claude Agent SDK lets a developer build AI agents in code, with Claude's capabilities, that carry out tasks autonomously. This passage follows the TypeScript SDK as its Hello World demo uses it.

**A parent and a subprocess.** Your program has a partner when it runs an agent. The SDK launches a Claude Code CLI process as a subprocess, and the two sides talk to each other through stdin and stdout, the subprocess's standard input and output streams.

**The binary that starts it.** Launching the subprocess takes a Node.js binary, and the `executable` option of `query()`, the SDK's main function, says which one. When you leave the option out, the value is `"node"`. To use the same runtime that is executing your own program, pass `process.execPath`:

```typescript
options: {
  executable: process.execPath
}
```

**A checkpoint before tools run.** An agent acts through tools, such as `Write` or `Edit`. Hooks are functions of yours that sit in front of those calls, where they can intercept, control and modify a call before it executes. The Hello World demo has a hook of the `PreToolUse` kind, which confines the writing of `.js` and `.ts` files to a directory named `custom_scripts`.

**What comes back.** The program receives a sequence of messages, each carrying a type. The Hello World demo describes three:

| Type | Contents |
|---|---|
| `system` | System-level messages and prompts |
| `assistant` | Claude's responses, which hold the actual message content |
| `result` | Tool execution results |

Code that wants to show what Claude said therefore reads the `assistant` messages.